**Taktile and its Claude connector**

Taktile describes itself, in its Claude marketplace listing on claude.com, as "the AI decision platform for financial services." According to the listing, four kinds of teams use the platform: credit, fraud, onboarding and compliance. These teams build, run and monitor automated decisions in Taktile, and the logic behind those decisions can contain AI models and Taktile Agents, the platform's own agents.

The Taktile plugin in the Claude marketplace is a connector. It brings a user's Taktile workspace into Claude, and its one-line summary in the marketplace reads "Build, test, and explain automated decisions in Taktile."

On the building side, a Claude user with the connector can create decision logic in Taktile and edit it. The listing describes this logic as draft decision logic, and it says that AI steps are included. Schemas and test data can be built and edited through the connector as well.

The connector also reaches two other parts of the workspace. One is Case Management, the area of Taktile where cases are kept, and there a user can look up a case and update it. The other is the user's set of Taktile Agents, which can be inspected and updated from Claude. Because Taktile Agents can form part of a decision's logic, the connector gives access both to draft logic and to the agents that such logic may involve.